Add Federation Rule Workspace and List Federation Rule Workspaces are beta Claude API operations on the workspaces of one federation rule. They use the same path with different methods:

```
POST /v1/organizations/federation_rules/{federation_rule_id}/workspaces
GET /v1/organizations/federation_rules/{federation_rule_id}/workspaces
```

`POST` adds a workspace to the rule, and `GET` lists the rule's workspaces. Both require an OAuth access token with the `org:admin` scope; Admin API keys are not accepted.